Claude Fable 5 is identified as `claude-fable-5` on the Claude API and as `anthropic.claude-fable-5` on Amazon Bedrock. A developer who needs to understand how identifiers like these work, and also how aliases and pinned snapshots work, will find all three topics explained in one place. In the Claude Platform documentation, that page is titled "Model IDs and versioning".